**Q: Does an effort level mean the same thing on every Claude model? We're migrating from Claude Opus 5.5 to Claude Fable 5.2 and I'd love to copy the config over unchanged.**

The ordering carries over, but the amount of thinking may not. Effort levels rank identically across Claude models, so `high` sits above `medium` on both of yours. How much a model thinks at a given level, though, can differ from one model to another.

So don't copy the value you tuned on Claude Opus 5.5, and the same goes for a value tuned on Claude Fable 5.1. Rerun your effort sweep, meaning test the levels against your evals again, on Claude Fable 5.2. Its default on the Claude API, `high`, is the recommended starting point.